Two places can supply environment variables to the policy helper in Claude Code's managed settings: the managed `env`, and the launching shell. Values kept in a user settings file or a `--settings` file stopped reaching it on November 12, 2026, when Claude Code 2.1.323 shipped. Administrators whose helper relied on those files need to move the variables. The managed setting in question is named `policyHelper`.